**Reply to a new hire: the Console side of setting up an MCP tunnel**

Hi Tomasz,

You asked which parts of the local MCP tunnel setup happen in the Claude Console. An MCP tunnel connects Claude to a private MCP server, and on Claude Platform it is in research preview.

Start with your role, because it has to be one that can manage MCP tunnels. Next, go to the MCP tunnels page and look at the workspace picker in the sidebar. Each tunnel is tied to one workspace, so select the right one before you press **New tunnel** and enter a name.

You will see an option labeled **Set up programmatic access**. Leave it off. We are using manual credential provisioning with Docker Compose, the shortest way to test locally. If this project later goes to production, switch to the Deploy with Helm or Deploy with Docker Compose guide rather than the quickstart.

Once the tunnel exists, open it and find **Connection**. Copy the **Domain**, which resembles `abcd1234.tunnel.anthropic.com`, and then the **Token**. For the token, click the eye icon first and copy afterward.

Your second visit to the Console comes after you have run the OpenSSL commands. The `data` folder will hold several files by then, and the one to register is `data/ca.crt`, the certificate of the certificate authority you created. On the tunnel detail page, click **Add certificate** and either upload the file or paste what is in it. The **Needs certificate** badge beside the tunnel's name then goes away.

Best,
Ingrid